**Waiting on, answering, and removing a Claude connector's file hosts**

Five minutes should pass between a host's approval and its first use for a Claude connector's file transfers (built on an experimental MCP extension). Taking a host off the list also needs a reviewer's sign-off, and it starts with the trash can button on that host's row. To respond to a reviewer or learn why a host was turned down, the developer clicks the status itself in the developer portal when it says **Needs your reply** or **Not approved**. A host still awaiting a decision is marked **In review**, and an accepted one **Approved**.